**A coding agent that halts halfway through a refactor**

A code-migration agent uses the Claude SDK's tool runner, the helper that runs tool calls for the application, on a message thread managed by the SDK's thread helper. Its requests enable Resumable Messages, the beta feature that lets a paused turn continue from a token. On big refactors the runner simply stops, and the developer has started writing code to pass the token along by hand.

The stop is expected. Without automatic resuming, a tool runner stops at `max_tokens` or at the server timeout. Passing the token by hand is unnecessary on the thread helper, because the helper sends it. The developer can resume in either of two ways: create a new tool runner on the same thread, or send a request with no messages.

Automatic resuming in the SDK is the other option. With it, the tool runner and the thread helper resume the turn themselves.